**Two of our clusters run MCP tunnels, one with federation and one provisioned by hand. Can they share the final deploy commands?**

Yes. Both modes of the Anthropic Helm chart for MCP tunnels (research preview on Claude Platform) end with an identical pair of commands, and the mode is decided by each cluster's `values.yaml`. Render the manifests for review first:

```bash
helm template mcp-tunnel \
  oci://us-docker.pkg.dev/anthropic-public-registry/charts/mcp-tunnel \
  --version 2.1.0 \
  -n mcp-tunnel \
  -f values.yaml > rendered.yaml
```

Once `rendered.yaml` has been reviewed, install with the same release name, chart and version:

```bash
helm install mcp-tunnel \
  oci://us-docker.pkg.dev/anthropic-public-registry/charts/mcp-tunnel \
  --version 2.1.0 \
  --namespace mcp-tunnel --create-namespace \
  -f values.yaml
```